To fit an IP infringement triage to a particular legal practice, Claude needs five pieces of configuration: decision posture (`## Decision posture on subjective legal calls`), integrations (`## Available integrations`), where the practice's IP is registered and enforced (`## IP practice profile`), enforcement posture (`## Enforcement posture`) and the user's role (`## Who's using this`). All five headings live in the practice profile at `~/.claude/plugins/config/claude-for-legal/ip-legal/CLAUDE.md`. Reading that file first is an instruction in `infringement-triage`, a skill of the ip-legal plugin in Anthropic's claude-for-legal repository.